Where does a $650 `null` total come from? In one example month, $500 came from usage with no claude.ai project and $150 came from Office move, a project without a `cost_code` value. The other total, $1,164 for `CC-4410`, combines Market analysis ($864) and Contract review ($300). Those two rows result from grouping by project tag alone. Adding the project grouping separates them into four rows, and grouping by project alone is also possible. All three are options of the beta Usage and Cost Analytics API reports for Claude Enterprise organizations.